`sources.instructions` and `sources.model` are read-only members of the `anthropic_beta_claude_tag_slack_workspace` data source in the Anthropic Terraform provider. The first lists every settings level that contributes text to the workspace's `instructions`, and the second names the level that `model` comes from. Both have the same six read-only nested attributes as `sources.guest_policy`:

```
default
slack_channel
slack_default
slack_grid_channel
slack_parent_channel
slack_workspace
```